Adding people who can run reports on Claude usage does not give a Claude Enterprise organization extra capacity. Each report a delegate runs counts toward the organization's monthly total, and it falls under the same cap on simultaneously running reports as everyone else's. Both the monthly smart reports limit and the limit on reports running at once are shared with smart reports delegates.